**Code review question: should this `sessions.create` call be wrapped in our own 429 retry?** *A colleague insists the Anthropic Python SDK just gives up the first time Claude Managed Agents throttles us.*

Your colleague is mistaken. When a request to a Managed Agents (beta) endpoint exceeds a rate limit, the API answers `429` with a `rate_limit_error` and a `retry-after` header holding the number of seconds to wait. The Anthropic SDK reads that header and retries the request automatically. A call such as `client.beta.sessions.create` therefore already has rate-limit retries built in. Reading `retry-after` and resending is work you take on yourself when you call the endpoints over raw HTTP without the SDK.